End users, in Claude Platform's zero data retention (ZDR) rules, are the people outside your company who use your product or service. If they can't direct or prompt the model, classify each offering in your product. Once your Anthropic account team confirms that you have only non-promptable offerings, those offerings don't need the Platform Zero Data Retention terms. Ask the account team three more things as well: how the ZDR eligibility check applies, how to separate traffic, and how many user profiles you need.